The `match` block of a Claude federation rule narrows Claude API access to one Idira Secure Workload Access (SWA) workload. Give `subject_prefix` the full SPIFFE ID and `audience` the Anthropic API URL:

```json
"match": {
  "subject_prefix": "spiffe://prod.example.com/k8s-nodegroup/ns/my-namespace/sa/my-service-account",
  "audience": "https://api.anthropic.com"
}
```

spiffe-helper, which writes the JWT-SVID identity token to a file, asks for the identical audience. Its `helper.conf` contains `jwt_audience = "https://api.anthropic.com"`.